A café chain's ordering assistant lets each branch manager connect a remote tool server and type a label for it. One manager entered "Café Menü (Berlin branch)", the app passed the label along as the server's name, and requests to Claude Sonnet 5.6 came back with a 400.

The app uses the MCP connector (beta `mcp-client-2025-11-20`), which lets Claude call tools on a remote MCP server from the Claude Messages API. Names used with it should be short and contain only ASCII letters, digits, hyphens and underscores. Other names can return a 400 on Claude Opus 5.6 and Claude Sonnet 5.6.

The developer can keep the friendly label for display and send a plain name in both places, since the two must match. In Python:

```python
mcp_servers=[{"type": "url", "url": "https://example/sse", "name": "menu-berlin"}],
tools=[{"type": "mcp_toolset", "mcp_server_name": "menu-berlin"}],
```